Consider two organizations, one on Claude Platform and one on Claude Platform on AWS, that each switch off an encryption key. In the first, Anthropic usually emails members able to manage encryption keys. In the second, the message usually reaches the person who completed setup, and Claude Models on Google Cloud (Anthropic managed) follows that same rule. The email concerns a revoked or disabled customer-managed key (CMEK), a key the organization holds in its own key management service.